`inbound/`, the folder for incoming legal correspondence in the litigation-legal plugin of Anthropic's anthropics/claude-for-legal repository, is kept apart from two other folders: `demand-letters/`, which holds outbound demands, and `matters/`, which holds the tracked portfolio. The reason is that inbound items follow their own workflow: read, triage, decide, and then respond or escalate to a matter. Not everything that comes in becomes a tracked matter.